# Briefing: authorization needed for each Zoom integration pattern

**Context.** The Zoom plugin for Claude is a partner-built plugin in the GitHub repository anthropics/knowledge-work-plugins, meant for planning, building and debugging Zoom integrations. Its guide "Retrieve Meeting Details and Subscribe to Events" sets five patterns side by side (Webhooks, WebSockets, Meeting SDK, RTMS and Reports API) on four measures: latency, scope, setup complexity and best use. It then lists authorization requirements, which differ from pattern to pattern.

**Requirements, as the guide states them**

- *REST API:* the OAuth scope `meeting:read:admin` or `meeting:read`. Either one is listed as sufficient.
- *Webhooks (server-side HTTP events):* an event subscription in the app config.
- *WebSockets (server-side events without an exposed endpoint):* Server-to-Server OAuth plus an event subscription.
- *Meeting SDK (client-side, in-meeting events):* an SDK Key/Secret plus signature generation.
- *RTMS (real-time media and events):* `meeting:read:admin` plus an RTMS-enabled account.

**Points to check while planning**

An app holding only `meeting:read` meets the REST API requirement, but not the one for RTMS, where the guide names the admin scope and adds a condition on the account itself. Moving from webhooks to WebSockets keeps the event subscription and adds Server-to-Server OAuth. The Meeting SDK entry names no `meeting:read` scope; it rests on the SDK Key/Secret and a generated signature. Every skill chain in the guide begins with the `zoom-rest-api` skill, which gets the meeting details first.